A student may come across another of a professor's old exams in the middle of the semester. In that case the forecast is not final: the analysis is run again and the outcome appended, since forecasts are versioned. They are stored in a folder per class with the date in the filename, at `~/.claude/plugins/config/claude-for-legal/law-student/exam-forecasts/[class]/forecast-[YYYY-MM-DD].md`. That location and the versioning rule come from `exam-forecast`, a skill in the law-student plugin of Anthropic's claude-for-legal GitHub repository.